**Q: Can `srt-win profile grant --include` override an exclusion, or add my temp folder?**

It can do neither. Anthropic Sandbox Runtime on Windows (alpha) lets you add directories, called inclusions, to its profile grant, the read access sandboxed commands have to parts of your user profile. An inclusion is refused when it is an excluded path or lies inside one, and the temporary directory, along with anything in it, is refused too. A directory that sits above an excluded path is a different case: it is admitted, but its children are granted one by one rather than the directory being granted whole.